# Porting guide: moving a streaming tool runner between Python and TypeScript

The Python and TypeScript Claude SDKs treat streaming in the tool runner almost identically. The tool runner is the beta helper that runs tools when Claude calls them and manages the conversation. In both languages a request parameter enables streaming, and the runner then yields `BetaMessageStream` objects, one per API call. Porting is mostly renaming.

| Step | Python | TypeScript |
| --- | --- | --- |
| Create the runner | `client.beta.messages.tool_runner(...)` | `client.beta.messages.toolRunner({...})` |
| Enable streaming | `stream=True` | `stream: true` |
| Loop over turns | `for message_stream in runner:` | `for await (const messageStream of runner)` |
| Loop over events | `for event in message_stream:` | `for await (const event of messageStream)` |
| Get the turn's accumulated message | `message_stream.get_final_message()` | `await messageStream.finalMessage()` |
| After the loop | `print(runner.until_done())` | `console.log(await runner)` |

The creation call carries the same fields on both sides. Python takes keyword arguments, with a tool such as `calculate_sum`:

```python
runner = client.beta.messages.tool_runner(
    model="claude-opus-5-6",
    max_tokens=1024,
    tools=[calculate_sum],
    messages=[{"role": "user", "content": "What is 15 + 27?"}],
    stream=True,
)
```

TypeScript takes one object holding `model`, `max_tokens`, `messages`, `tools` and `stream: true`.

Three differences deserve attention during a port. The accessor loses its `get_` prefix: `get_final_message()` becomes `finalMessage()`. TypeScript awaits that call and uses `for await` at both loop levels. The final line changes form as well, since the Python pattern calls `until_done()` on the runner while the TypeScript pattern awaits the runner object directly.